**Staying at a 200K context window in Foundry**

Some Claude models get a 1M token context window by default when Claude Code runs through Microsoft Foundry, namely Opus 4.7 and later, Sonnet 5 and later, Haiku 5.5 and the Fable models. A user who prefers to work with a 200K window can opt out of the larger one. The setting for this is `CLAUDE_CODE_DISABLE_1M_CONTEXT=1`.